**The restart command is refused**

Elena maintains her company's internal tools and wants a fresh start for the Claude Code session she is in. She types `/restart`, and Claude Code declines:

```
Can't /restart here. Exit and run claude respawn --all
```

This message appears where the `/restart` slash command can't be used, and it names the alternative. The replacement is a shell command, so it is typed at the terminal prompt outside the session and not in the conversation with Claude. Elena exits first and then runs this in her shell:

```bash
claude respawn --all
```

The order matters to follow the message as written: leave Claude Code, then run `claude respawn --all`. The command belongs to the group used for managing Claude Code sessions from the shell.